**Finding everything a recurring job may do unprompted**

Ingrid is tidying up after a busy quarter in operations and wants to withdraw permissions that she gave her recurring Claude jobs.

In Claude Desktop on third-party (3P), the page of a scheduled task (a prompt saved with a schedule) lists its lasting approvals under **Always allowed**, where she can remove them. That list leaves out two kinds of approval:

* An **Allow for all tasks** approval for a plugin's own server can also answer a run. The plugin's page lists it, not the task's page.
* In version 19.56994.0 or later, a scheduled task also needs an approval to exchange files with a managed MCP server, and the task's page doesn't list it.

If a run still uses a plugin's server unprompted after Ingrid empties **Always allowed**, the plugin's page is where to look.